**Connecting an agent to a database or internal API behind a firewall**

Say a private MCP server sits in front of your database or an internal API, and a Claude Managed Agents (beta) agent needs it. Moving to a self-hosted sandbox isn't required, since a session running in Anthropic's cloud sandboxes can get to that server. A session that you do self-host may use public MCP servers as well as private ones reached the same way. The feature providing that path into your network is an MCP tunnel.